The maintainer of a library catalog assistant is going back to an older version on Docker Compose after seeing `no encryption key is configured`. She has copied the `CMA_STORE__CREDENTIALS_ENCRYPTION_KEY` line from the new `.env` to the old one and run `docker compose down` in the old directory. Some stored secrets may still be unencrypted.

That matters because a self-hosted Claude Managed Agents server with a key can't use unencrypted secrets. The `reseal` command encrypts those that remain. It is run from the new Compose directory, after starting the server there:

```bash
docker compose up --build -d cma-server
docker compose exec cma-server sh -ec '
  case "$(uname -m)" in x86_64) plat=linux_amd64 ;; aarch64) plat=linux_arm64 ;; esac
  exec "/opt/cma-server/bin/$plat/cma-server" reseal -config /etc/cma-server/config.yaml'
```

The `case` line picks the `linux_amd64` or `linux_arm64` binary to match the machine. Once the secrets are encrypted, she redeploys the old release.